Opus and Sonnet models account for eleven of the model IDs that Claude Managed Agents (beta) supports.

- Opus, seven models: `claude-opus-5-6`, `claude-opus-5-5`, `claude-opus-5`, `claude-opus-4-8`, `claude-opus-4-7`, `claude-opus-4-6`, and `claude-opus-4-5-20251101`.
- Sonnet, four models: `claude-sonnet-5-6`, `claude-sonnet-5-5`, `claude-sonnet-5`, and `claude-sonnet-4-6`.

Among these, only `claude-opus-4-5-20251101` has a date in its ID. The feature supports Fable, Mythos, and Haiku models as well.